Anyone looking for the Model Context Protocol (MCP) community group on tool annotations can find it on Discord in the channel #tool-annotations-ig. The people facilitating it, as of the charter dated 2026-04-20, are Robert Reichel from OpenAI and Sam Morrow from GitHub, both serving an initial term. The group that they lead is the MCP Tool Annotations Interest Group.